# Service account membership in a Claude API workspace

An organization administrator who needs to know which service accounts belong to a given workspace can ask the Claude API directly. The endpoint for this is called List Service Account Workspace Members:

```
GET /v1/organizations/workspaces/{workspace_id}/service_accounts
```

Its one path parameter, `workspace_id`, is a string holding the ID of the workspace to inspect. The call requires an OAuth access token with the `org:admin` scope and does not accept Admin API keys.

A successful response is an object with two members. The first, `data`, is an array of `ServiceAccountWorkspaceMember` objects, each describing one membership. The second, `next_page`, is either a string cursor for fetching more results or null. A sample 200 response looks like this:

```json
{
  "data": [
    {
      "created_by_actor_id": "created_by_actor_id",
      "implicit": true,
      "service_account_id": "service_account_id",
      "type": "service_account_workspace_member",
      "workspace_id": "workspace_id",
      "workspace_role": "workspace_admin"
    }
  ],
  "next_page": "next_page"
}
```

The sample entry carries six fields: `created_by_actor_id`, `implicit`, `service_account_id`, `type`, `workspace_id` and `workspace_role`. The `type` value is the string `"service_account_workspace_member"`. Every entry reports the service account's `workspace_role`, so the list answers two questions at once: which service accounts are members, and which role each one holds. In the sample, that role is `workspace_admin`.

One kind of membership is deliberately absent. The implicit default-workspace membership is not part of this list, so the result should not be read as covering it.